**How the future notification gets created**

Once the right date for a doctor's appointment is known, something still has to set up the notification, and Claude has no mechanism of its own for that step. A custom tool built by the developer fills the gap by creating the reminder on Claude's behalf. The reminder project in the Claude Academy course "Claude with Google Cloud's Vertex AI" calls this tool "set a reminder".